Faster replies and fewer unneeded API calls are both goals a developer might set when deploying Claude as a real-time support chatbot. A single addition to the HTTP service around the chatbot code, whether that wrapper uses Flask, FastAPI or something else, can help with the two at once. That addition is caching.